**I ran the cell that edits the plan in the Claude Cookbook's synthetic test data notebook, and my plan came out identical. What did I miss?**

Most likely the phrase being replaced isn't in your plan. The Python notebook "Generate synthetic test data for your prompt template" edits `planning_text`, the plan that Claude (`claude-sonnet-5-5`) wrote for generating variable values, with a string replacement:

```python
planning_text = planning_text.replace(
    "each with a question and answer format",
    "each with a question and answer format and associated number.",
)
```

The planning text generated for you may be worded slightly differently, and `replace` only changes text that matches its first argument. Run `print(planning_text)`, find the wording your plan actually uses, and rewrite the call so the first argument matches it. Then pass the edited plan to the notebook's `get_test_data` helper.